Every morning a ski resort's Python script asks Claude for a snow report and posts the first piece of the reply to its website. That worked on Claude Opus 5 with thinking disabled. Since the move to Claude Fable 5.2, the first piece is no longer the report.

A Messages API response holds a list of content blocks, each with a `type`. Adaptive thinking is always on for Claude Fable 5.2, and `thinking` blocks come first, so position zero can't be trusted to hold the answer. The script should pick blocks by `type`:

```python
report = content[0].text  # Before

report = "".join(b.text for b in content if b.type == "text")  # After
```

Any workload that ran on Claude Opus 5 with thinking disabled deserves a search for positional reads like `content[0].text` before its traffic moves to Claude Fable 5.2.